**"Anthropic could not assume the verify role" with `anthropic-efs-ingest`: can I fix the roles?**

*New S3 bucket for Enterprise Frontier Safeguards. **Test setup** has never passed.*

Editing roles won't help. In Enterprise Frontier Safeguards (EFS, in beta), fixed role names on a bucket that never passed mean you used an earlier setup file, and Anthropic rejects new buckets like that. Start over:

1. Delete the storage destination in the Claude Console.
2. Use **Connect storage** again with a new bucket name and the dialog's file or values. With Terraform, work in a new folder and don't apply in the old one.
3. If no other bucket uses the earlier roles, you may remove them, then delete the unused bucket.